Writing separately for dentists, machine shops and dozens of other trades is more than a small content team can manage, and its editor wonders how anyone does it. Cox Communications uses CAMI (Content and Audience Mapping Intelligent assistant), described in the Claude case study of June 29, 2026. CAMI is the marketing member of Cox's "ami" family of marketing and sales agents, named with the French word for friend. Cox's B2B unit markets across 120 micro-industries and eight customer segments. Working from a shared knowledge base, CAMI generates the campaign brief, plans the work, and produces content tailored to each micro-industry and segment. It factors in how many products a customer already has, how they use them, and what competitive intelligence suggests about their area.